A finance team may ask for Claude spend per day, an operations dashboard may want token usage per hour or per minute, and a manager may want the biggest consumers ranked by cost, tokens or requests. Each view can be broken down by model, service tier, workspace, API key or requesting identity. In a Claude Enterprise organization, cost and usage can also be charged back by claude.ai project and project tag. All of these reports come from the Usage and Cost Analytics API (beta).